Mechanics at a bicycle repair chain type notes into a tablet, and those notes need to reach an agent that drafts estimates. The developer has a session ready but holds only a bare string and isn't sure how to package it.

Communication with Claude Managed Agents (beta) is event-based, so the note travels as an event. In the Python SDK the call is `client.beta.sessions.events.send`, which takes the session ID and an `events` list of event objects. Two lists are involved. The outer one holds events, even when there is only one. The inner one, `content`, holds the content blocks of the `user.message`, and the text sits in a block of type `text`. The same event starts the agent's work or continues it.

```python
client.beta.sessions.events.send(
    session.id,
    events=[
        {
            "type": "user.message",
            "content": [
                {"type": "text", "text": "Estimate a chain and cassette replacement"},
            ],
        },
    ],
)
```